**Can an agent's allowlist widen what a locked-down cloud environment permits? I'd like to add `arxiv.org` on the agent only.**

No. In Claude Managed Agents, a cloud environment with `limited` networking has an `allowed_hosts` list, and every `allowed_domains` entry on an enabled `web_search` or `web_fetch` tool has to fall within it. If `arxiv.org` is on the tool's list and the environment doesn't cover it, creating the session fails with a 400 error. Adding the entry later through a session update gets the same 400.

Two fixes work: add the host to the environment's `allowed_hosts`, or remove the entry from the tool's `allowed_domains`. Since you want the site, extend `allowed_hosts`. This check is tied to `limited` networking; `unrestricted` networking and self-hosted environments don't limit these tools.